**Our Claude Enterprise audit log shows a data export, and nobody I've asked remembers running one. Can I check whether it came from Anthropic's side?**

You can. Both export events, `org_data_export_started` and `org_data_export_completed`, carry the same two fields in `event_info`. The field `initiated_by_anthropic` is a yes/no value that shows whether Anthropic started the export. The other field, `export_type`, describes the export as all organization data. Since both events include these fields, either row answers the question. If the value is no, look at the `actor_info` and `ip_address` columns on the row, which hold actor information and the IP address when those are available.